**Background updates and usage limits in Claude Home Screen widgets**

A Claude Home Screen widget is a custom phone or tablet widget that a user creates by describing it to Claude. Anthropic released the feature in beta on December 14, 2026. Claude's role does not always end when the widget is built, because a widget can itself use Claude. A meeting widget, for example, can have Claude pull out what the user needs to know for a meeting.

Widgets keep working when the Claude app is closed. According to Anthropic, they usually refresh every 15 to 60 minutes. This background updating has a time condition: if the user goes seven days without opening the Claude app, updates from Claude and from the app connected to the widget pause. They remain paused until the user opens the Claude app again.

Two kinds of activity count toward the usage limits of the user's plan. The first is creating widgets. The second is the requests that widgets make to Claude, and these count even when the Claude app is closed. A widget that uses Claude can therefore draw on a plan's limits at times when the user is not in the app.

Once a user has passed the plan's limit, the widgets use the user's usage credits, on the condition that the user has turned those credits on.